**First time changing an agent's model from Python**

*I'm new to Claude Managed Agents. I have the retrieved agent in a variable called `agent` and want it on `claude-opus-5-6`. Which method do I call, and what goes in it?*

Call `client.beta.agents.update()` in the Python SDK (Managed Agents is in beta). Pass the agent's ID, the `version` from the agent you retrieved, and a `model` object:

```python
updated_agent = client.beta.agents.update(
    agent.id,
    version=agent.version,
    model={
        "id": "claude-opus-5-6",
        "effort": "medium",
        "inference_geo": "us",
    },
)

print(updated_agent.model)
```

Here `effort` sets the model's effort level and `inference_geo` pins where inference runs. Treat `"medium"` and `"us"` as sample values, and change or remove them to match your choices. The update replaces the whole `model` value, so include every setting you want to keep. If the new model doesn't support one, the API returns a 400 error and leaves the agent unchanged.